A message such as "Return here when you have finished" belongs in any product that sends end customers to Anthropic's Verification Portal with an enrollment link. The product can't rely on a redirect, because the customer stays in the portal. It can't wait for a notice from Anthropic, because none is sent, and retrieving the customer's user profile reveals no linked field. This absence of any signal is how user profile linking works on Claude Platform.